**Okay, the worker uses cloud credentials. But the little script on my laptop that creates sessions still needs a Claude API key, doesn't it?**

Not when you use Claude Managed Agents (beta) through a cloud platform. On Claude Platform on AWS and on Claude Models on Google Cloud (Anthropic managed), the calls you make from your own machine, such as creating a session on a self-hosted environment or reading its queue stats, authenticate with that platform's credentials in place of a Claude API key.

The arrangement you have in mind belongs to the Claude API. There, your machine uses a Claude API key, kept off the worker host, while the worker uses an environment key. On the two cloud platforms, both the worker and your laptop script use the platform's credentials.